**Can several Claude Code sessions work together and talk to each other?**

*I'm new to this and picturing something like a small crew: one session in charge, others doing pieces of the job, and me able to jump in with any of them. Does that exist?*

It does, under the name agent teams. An agent team is a group of independent Claude Code sessions. The individual sessions are called teammates, and a team lead coordinates them. Teammates send messages to one another, and you aren't limited to talking through the lead: you can interact with any teammate directly.

Keep in mind that agent teams are experimental and disabled by default. You have to enable the feature before you can run a team in Claude Code.